**Placeholder in Claude Code skill description gets escaped. Options?**

*I want users to see that my skill takes a branch name, but `<branch>` turns into `&lt;branch&gt;`.*

You have two ways around it. Claude Code escapes angle brackets in the `description` and `when_to_use` fields of a skill's frontmatter, the YAML header of `SKILL.md`, so either change the brackets or change the field.

1. Swap to square brackets. `[branch]` appears exactly as you wrote it.
2. Take the placeholder out of the description and add a separate line, `argument-hint: <branch>`, which Claude Code shows after the command name.

One caution applies to the second route: if the same skill is also uploaded to claude.ai or the Skills API, first confirm that `argument-hint` is accepted there.